**From policy clause to checked rule**

Policy prose has to become machine-applicable rules only when the policy itself changes, not each time content arrives. In the Claude Cookbook's moderation pipeline ("Content policy enforcement with Claude"), Claude performs that conversion clause by clause, expressing each one as rules over the typed fields defined in the schema. The output is not simply trusted: a static validator inspects it and drives a repair loop. This once-per-policy-change step is called the compiler.